Mei borrowed a tool configuration from a colleague's agent application and dropped it into her project's `.mcp.json`, expecting it to work in Claude Code. The tools never show up, and she sees this, with the server's name filled in:

```
Skipped — MCP server "<name>" declares type "sdk", which only an SDK host application can register
```

The entry declares `"type": "sdk"`, which describes an in-process MCP (Model Context Protocol) server. Only an SDK host application can register a server of that kind, for example an Agent SDK application or the Claude Code desktop app. Claude Code skips a `"type": "sdk"` entry wherever it finds one in `.mcp.json`, `~/.claude.json` or settings, so moving the entry among those places changes nothing. Mei's in-process server has to be registered by an SDK host application. Servers that she adds herself with `claude mcp add` use other transports, such as remote HTTP or local stdio.